**Q: WisdomAI plugin: which tools cover chats, and which cover reviewed queries?**

The WisdomAI plugin's Claude marketplace listing names three tools with "chat" in the name and three that refer to reviewed queries.

Chat tools:

```
new_chat
get_chat_result
cancel_chat
```

Reviewed-query tools:

```
list_reviewed_queries
get_reviewed_query
delete_reviewed_query
```

The plural form appears only in the list tool, `list_reviewed_queries`. The other two, `get_reviewed_query` and `delete_reviewed_query`, use the singular. These six tools are part of a longer WisdomAI tool list in which the remaining names all refer to domains, such as `list_domains_v2` and `get_domain_metric`.